**`memory_toolset_20261030` and its default policy together**

`memory_toolset_20261030` gives an agent access to a memory store in Claude Managed Agents on Amazon Bedrock (beta), and you enable it by adding it to the agent's tools. It replaces directory access, because Amazon Bedrock doesn't mount a store as a directory. Check its permission policy as you add it. When none is set in the toolset's `default_config`, it receives `always_allow`, and the agent can then both write memories and delete them with no approval from you.